**Who can read secrets saved by a Dockerized MCP Inspector**

Root, each member of the host's `docker` group, and any person holding a backup, snapshot or copy of the volume can read the MCP Inspector's secrets if a volume is mounted on `/home/node/.mcp-inspector` and no key has been supplied. What they see includes all acquired OAuth tokens, saved client secrets, and saved `env:` values for stdio MCP servers, none of it encrypted. The container writes this material to a file on the volume called `secrets.json`.